`test-fixtures/corpus/threads/INC-2028.md` is a file in Anthropic's On-Call Kit repository on GitHub, `anthropics/oncall-kit`. It holds a fictional incident thread, and its heading labels it a test fixture: "FICTIONAL — test fixture". In the thread, a CI alert named `runner-orphans` fires and an on-call engineer picks it up, investigates, identifies a root cause, applies a fix and resolves the incident once metrics return to baseline. The people, dates and details in INC-2028 are made up and describe no real outage.